**Q: I have a GEO accession and want the raw reads. How do I get the FASTQ files with Anthropic's bio-research plugin?**

A: Use the `download` command of `sra_geo_fetch.py`, a script in the plugin's nextflow-development skill (in the knowledge-work-plugins repository on GitHub). Give it the study's GEO ID and an output directory:

```bash
python scripts/sra_geo_fetch.py download <GEO_ID> -o <OUTPUT_DIR>
```

For the study GSE110004, that could be `python scripts/sra_geo_fetch.py download GSE110004 -o ./fastq`. The FASTQ files, which hold the raw sequencing reads, come from ENA (the European Nucleotide Archive) rather than from NCBI's SRA (Sequence Read Archive). The skill's GEO/SRA acquisition guide gives speed as the reason: it says that ENA is faster than SRA.